Hannah, a freelance developer on the Max plan, owns a Linux workstation and a Windows laptop. She'd like a Claude Code cloud session to run a build tool installed on her own machines, and she needs to know whether her setup qualifies.

Connecting a computer to a cloud session is offered on Pro, Max, Ultra, and Team plans, and only in sessions she starts herself outside a project. The connection goes through Claude Desktop, and for Pro, Max, and Ultra the minimum version depends on the operating system:

- **macOS or Linux**: v5.11492.5 or later
- **x64 Windows**: v19.28495.0 or later

Her Linux workstation qualifies once Claude Desktop is at v5.11492.5 or newer. Connecting a Windows computer is rolling out gradually, so her laptop may not have the option yet even with the right version installed.